Today, a houseplant-care app answers single questions like "why are the leaves yellow?" by calling the Claude API directly. Next quarter it adds an agent that builds a whole season's care plan. The developer wonders whether the monitoring she sets up now will carry over.

It will. On the Claude API, OpenTelemetry tracing in the Anthropic SDK has the status Available for two APIs, the Messages API and Managed Agents, each with all models.

A Messages API call gets an `anthropic.messages.create` span, a record of that one request. For Managed Agents, the SDK traces the requests that her code sends, such as events sent to a session. The session itself and the agent's work in it, such as model requests, are covered by API tracing, which she would set up as well. Her application's OpenTelemetry exporter sends the SDK spans to her observability platform.